**New MCP tunnel install behind a forward proxy: what comes first, and what do I need?**

*I'm new to Claude Enterprise MCP tunnels. Should I install with Helm and sort out our outbound proxy later?*

Go the other way round. On a new install, start with the forward proxy setup, before you begin the Helm setup or the Docker Compose setup.

Whether the install is new or already running, have these ready:

* The address of an HTTP forward proxy that permits the tunnel stack's connections to Anthropic.
* A route for the remaining outbound traffic, with image pulls as one example.
* If your organization has an IP allowlist, an entry on it for the forward proxy's egress address.